**A weekly report on safety activity**

Every Monday, the engineering manager of a homework-help service wants a summary: how many safety items came in, when, on what grounds, and whether anything was done. A developer worries this means parsing thousands of conversations.

With Enterprise Frontier Safeguards (EFS), currently in beta, the Safety Cases themselves supply that material. A Safety Case holds identifiers plus details such as:

- status
- timestamps
- policy categories
- any enforcement action taken
- references to the related Transcripts

The report can count cases by policy category, order them by timestamp, and list enforcement actions without touching conversation text. Quoting a student's question or Claude's answer is a different matter, because a Safety Case never includes the prompts or responses. Those are in the Transcripts, the readable copies written for your team, and each case's references point to the relevant ones.